**Compliance API: on before traffic, and kept on**

The Compliance API must be running for a request to an Enterprise Frontier Safeguards workspace to get a Transcript, the material that Anthropic sends for your team to read. In this Claude Platform beta, any request sent while the Compliance API is off has no Transcript, which means your team can't review it later. Check that it is on before you send requests, and keep it on afterward.